**Meeting Conditional Access policies at gateway sign-in in Claude Desktop on 3P**

Organizations on Microsoft Entra ID with Conditional Access device or token-protection policies can have Claude Desktop on third-party (3P) sign users in through the operating system instead of the browser. Windows uses Web Account Manager and macOS uses Company Portal, while Linux is not supported. The `inferenceGatewayOidc` object must have its `issuer` equal to `https://login.microsoftonline.com/{tenant-id}/v2.0`. This flow is selected by setting the deprecated, still working key `inferenceGatewayOidcAuthFlow` to `broker`.